Claude Tag posts a new reply in the task's thread when it needs the user or has a result. The reply carries one of three things: a question, a problem that Claude cannot solve alone, or the finished work. After asking a question, Claude waits for the answer. Quiet usually means that Claude is working, since it usually says so in a reply when the work gets blocked instead of going silent.